**Code review: starting a tool library for semantic tool search**

A teammate is adapting the Claude Cookbook recipe "Tool search with embeddings", in which Claude discovers tools through an embedding-based search, and submitted this draft for the Anthropic Python SDK:

```python
import anthropic

claude_client = anthropic.Anthropic()

TOOL_LIBRARY = [
    {"name": "get_timezone"},
]
```

**Key loading.** `anthropic.Anthropic()` reads the API key from the environment. The recipe keeps the key in a `.env` file as `ANTHROPIC_API_KEY=your_key_here` and calls `load_dotenv()` from python-dotenv first. The draft skips that call.

**Model name.** Nothing here says which Claude model the notebook uses. Define it once as a constant, as the recipe does, so that updates are easy.

**Tool entry.** Each item in the `TOOL_LIBRARY` list is a tool definition dictionary with a `name`, a `description` and an `input_schema`. The schema has `"type": "object"`, a `properties` dictionary and a `required` list.

```python
import anthropic
from dotenv import load_dotenv

load_dotenv()
MODEL = "claude-sonnet-5-5"
claude_client = anthropic.Anthropic()

TOOL_LIBRARY = [
    {
        "name": "get_timezone",
        "description": "Get the current timezone and time for a location",
        "input_schema": {
            "type": "object",
            "properties": {
                "location": {
                    "type": "string",
                    "description": "City name or timezone identifier",
                }
            },
            "required": ["location"],
        },
    },
]
```

**Library size.** Starting small is fine. The recipe's own library has 8 tools in two categories, Weather and Finance, with `get_weather`, `get_forecast` and `get_air_quality` joining `get_timezone` on the weather side. That size was chosen for clarity alone, and the search approach needs no modification to handle hundreds or thousands of entries.